**We store only the batch ID in our database and plan to re-read Claude's batch output whenever an analyst asks, maybe months later. My understanding is that we get 29 days from completion and can extend from there. Sound right?**

Two parts of that plan need fixing. Results from the Claude Message Batches API are available for 29 days, and the count starts when the batch is created, not when it finishes. A batch that takes the maximum 24 hours to process has already used one of those days by the time it ends. A lookup months later falls outside the window, so a stored batch ID isn't enough. Retrieve the results once the batch has ended and save them in your own database. In the Go SDK, `client.Messages.Batches.ResultsStreaming` reads them.